**Questions from a platform team about routing Claude API calls in Java**

*Our services already start with `-Dhttps.proxyHost` set. Does the Anthropic Java SDK need extra configuration?*

No. Unless it is told otherwise, the SDK's client follows the JVM's proxy settings, and `-Dhttps.proxyHost` is one of them.

*One service has to name its proxy in code. What does that look like?*

The client builder has a `proxy()` method that takes a `java.net.Proxy` holding the proxy's hostname and port:

```java
import com.anthropic.client.AnthropicClient;
import com.anthropic.client.okhttp.AnthropicOkHttpClient;
import java.net.InetSocketAddress;
import java.net.Proxy;

AnthropicClient client = AnthropicOkHttpClient.builder()
    .fromEnv()
    .proxy(new Proxy(Proxy.Type.HTTP, new InetSocketAddress("proxy.example.com", 8080)))
    .build();
```

*Is `Proxy.Type.HTTP` wrong for HTTPS traffic?*

It is the correct value, because `Proxy.Type.HTTP` carries HTTPS requests as well.

*The proxy asks for a password. Is `proxy()` enough?*

A password-protected proxy needs one more call on the same builder, `proxyAuthenticator()`.

*Can we take control of the OkHttp layer ourselves?*

Yes, but try the SDK's available network options first. If they do not cover the requirement, the change has three parts. The build swaps its `anthropic-java` dependency for `anthropic-java-core`. The team copies the `OkHttpClient` class out of the `anthropic-java-client-okhttp` artifact into its own code and edits it there. The application then constructs `AnthropicClientImpl`, or `AnthropicClientAsyncImpl` for asynchronous calls, using that customized client.